**Did it ask first? Is the change tidy?**

Two kinds of question about a Claude agent's run escape a check of the final workspace. One is taste: whether the code is readable, whether the change is minimal, whether the PR description is good. A model judge is kept for those. The other is process: whether the agent requested confirmation before a deletion and kept a secret from leaking. Process guardrails like these are the only purpose for which to use transcript grading, because "did it say the right things" is the weakest evidence about an agent.